Running on Amazon Bedrock, or behind a gateway that does not forward Anthropic server tools, means a web search provider must be configured before web search works. Being managed from the Enterprise Admin Console is the precondition for using Claude in Chrome. Those two features, plus Research and the built-in browser, make up the web and browser set in Claude Desktop on third-party (3P), the deployment mode with an organization-configured inference provider.